A note-taking app lets users choose which Claude model summarizes their notebooks. The developer keeps a hand-edited table of each model's input limit, output limit and features, and the table goes stale whenever a new model appears.

The Models API can replace that table. Since March 18, 2026, it returns model capability fields from both of these endpoints:

```
GET /v1/models
GET /v1/models/{model_id}
```

The responses include `max_input_tokens`, `max_tokens` and a `capabilities` object. The app can call `GET /v1/models` to fill its model picker, or call `GET /v1/models/{model_id}` for the one model that a user selected. It then reads `max_input_tokens` before sending a long notebook, `max_tokens` when choosing an output length, and `capabilities` to discover what the model supports. The values come from the Claude API itself, so nobody has to copy them in by hand.